**Skills, plugins, and scheduled tasks in a Claude Desktop on 3P export**

An export from Claude Desktop on third-party (3P) takes saved skills, uploaded plugins, and scheduled tasks to a new device. They arrive turned off, and the user turns on the ones they want after the import. Before turning on a scheduled task, the user turns it off on the old device, or it runs on both. Plugins uploaded in the **Code** tab on a version before 4.23118.0 don't move and must be uploaded again.